`Name` and `Type` on an Anthropic-defined tool struct in the Anthropic Go SDK are `constant.*` types. Their zero value marshals to the correct JSON, so neither field has to be assigned, and the web search entry below is complete. The tool-search params, `ToolSearchToolRegex20251119Param` and `ToolSearchToolBm25_20251119Param`, are the exception: their `Type` is a string enum that must be set.

```go
Tools: []anthropic.ToolUnionParam{
    {OfWebSearchTool20260318: &anthropic.WebSearchTool20260318Param{}},
},
```